**Several admins create Claude workspaces at our company. Can we make using our own bucket mandatory for new ones instead of relying on people to remember?**

Yes. An organization can use a policy for new workspaces to require customer-owned storage for every new workspace that keeps Sealed Safety Data.

Customer-owned storage is part of Enterprise Frontier Safeguards (EFS), which is in beta. It keeps a workspace's Sealed Safety Data in a bucket in your own cloud account. A bucket is chosen per workspace, either by selecting it in the Claude Console or by attaching it through the Admin API, and the policy turns that choice into a requirement for those new workspaces.